Lena is writing an internal admin tool for a property management firm. A form collects two identifiers, one for a workload identity federation rule and one for a workspace, and she is unsure where each goes in the request that links them.

In the Claude API's beta organization API, the Add Federation Rule Workspace endpoint splits them. The rule's ID is the string path parameter `federation_rule_id`:

```
POST /v1/organizations/federation_rules/{federation_rule_id}/workspaces
```

The workspace is given by its tagged ID, a string sent as the body parameter `workspace_id`:

```json
{
  "workspace_id": "wrkspc_01AbCdEfGhJkLmNpQrStUvWx"
}
```

So her tool builds the URL from the first form field and the JSON body from the second. The request must be authenticated with an `org:admin` OAuth access token, because Admin API keys are not accepted.